More customer inquiries at Coinbase are resolved without human intervention, Anthropic's case study reports, and it credits this rise in automation to the exchange's customer support chatbot. That chatbot is described as an agentic system with robust financial compliance guardrails, in which Claude rephrases queries, generates responses, and styles the output.